How much to describe the subject and setting depends on which QuickDesign video model receives the prompt. On Seedance R2V, the reference-to-video model, long descriptions dilute the reference image, the QuickDesign skill says. Where there is no `@Image1` reference label to lean on, as with Sora 2 Image-to-Video (`sora2-i2v`), the description itself matters, and the skill asks for prompts that are descriptive while staying tight. This guidance appears in the anthropics/claude-plugins-community repository.